With no money for ads, the maker of a small meal-planning app wants other people to talk about it. She needs to know her options and which will take the least of her time.

The campaign-plan skill in Anthropic's marketing plugin calls these earned channels, and its Channel Selection Guide lists five:

| Channel | Best for | Effort |
|---|---|---|
| PR/Media | Awareness, credibility, launches | High |
| Guest content | Audience expansion, SEO, credibility | Medium |
| Influencer/Partner | Audience expansion, trust | Medium-High |
| Community | Awareness, trust, feedback | Medium |
| Reviews/Ratings | Credibility, SEO, consideration | Low-Medium |

PR means public relations and SEO means search engine optimization. The skill notes that earned channels require time, where paid ones require spend. Reviews and ratings carry the lowest effort rating, while PR, the channel named for launches, carries the highest. For feedback from users, the guide names community.